**A hand-built sign-in request comes back with status 400**

Menus at a restaurant chain are translated by a shell script that swaps its identity provider's JWT for a Claude API token. After someone types the workspace's display name, `kitchen-prod`, into the request, the call returns 400.

This swap is the Workload Identity Federation (WIF) token exchange at `POST /v1/oauth/token`, which reports errors in the standard API error shape. Status `400 invalid_request_error` has three possible causes: a malformed `federation_rule_id`, a missing required field, or a `workspace_id` that is neither a well-formed `wrkspc_...` ID nor the literal `default`. The display name triggers the third. The literal `default` passes this check but is deprecated, so the script should send the tagged ID:

```json
{
  "grant_type": "urn:ietf:params:oauth:grant-type:jwt-bearer",
  "assertion": "<JWT>",
  "federation_rule_id": "fdrl_...",
  "organization_id": "<organization UUID>",
  "workspace_id": "wrkspc_..."
}
```